**Semgrep plugin: the rule library**

Semgrep's rule library is what powers the analysis that the Semgrep plugin brings to Claude Code, according to the plugin's marketplace listing. The listing says that capabilities including static application security testing (SAST), software composition analysis (SCA) and secrets detection are "all powered by Semgrep's extensive rule library with minimal false positives." A false positive is a reported problem that turns out not to be a real one.